**If I turn off auto-verify, do I lose previews?**

In Claude Desktop's Code tab I'd like to stop the automatic screenshots and error checks after each edit on one project.

**Answer:** Previews stay. With auto-verify disabled, preview tools remain available, and you can ask Claude to verify at any time. To disable it per project, add `"autoVerify": false` at the top level of `.claude/launch.json`:

```json
{
  "version": "0.0.1",
  "autoVerify": false,
  "configurations": [
    {
      "name": "my-app",
      "runtimeExecutable": "npm",
      "runtimeArgs": ["run", "dev"],
      "port": 3000
    }
  ]
}
```

Alternatively, turn off **Auto-verify changes** in the Browser pane's **⋯** menu. When the option isn't listed there, open **More settings** in that menu.